**What actually happens at Carvana when a production alert shows up in Slack? Does someone still have to pick it up first?**

No engineer has to pick it up before the investigation starts. According to Anthropic's customer case study, Carvana, the large North American online car retailer, uses Claude Tag, an AI agent that works inside Slack, to begin investigating a production alert as soon as it reaches Slack. Claude Tag identifies which team owns the affected code and posts a root-cause analysis written in that team's preferred format. All of this happens before an engineer begins manually working through the issue. Previously, a production alert at Carvana waited for an engineer.